An elevator-service company's dispatch assistant is returning errors, and the engineer on duty wants a hop-by-hop list to check, starting where Claude's traffic enters the company network and ending at the fault-code MCP (Model Context Protocol) server.

The link is an MCP tunnel on Claude Platform, a research-preview feature granted on request. Inside the network a request follows this order:

1. cloudflared, the connector container, passes the traffic to the proxy on `localhost:8080`.
2. The proxy, Anthropic's routing component, terminates inner TLS, the encrypted session that began at Anthropic's back end.
3. The proxy validates that the upstream IP falls within an allowed range.
4. The proxy routes the request by hostname to the upstream MCP server, here the fault-code server.

The response returns along the same path, reversed, so there is no separate return route to inspect.